Ten minutes after launching a bulk job, a developer at a veterinary clinic chain spots that the appointment-reminder prompt still contains last year's opening hours. Killing the Java process achieves nothing, because the requests were already handed to the Claude API's Message Batches API, which processes Messages API requests asynchronously at 50% of standard prices.

A submitted batch is stopped through the API itself. In the Claude Java SDK, `cancel` takes the batch ID and gives back a `MessageBatch` object describing the batch:

```java
import com.anthropic.models.messages.batches.MessageBatch;

MessageBatch canceled = client.messages().batches().cancel(batch.id());
```

Here `batch` is the `MessageBatch` that `client.messages().batches().create(...)` returned at submission. The ID is the only argument, so the clinic's service saves `batch.id()` whenever it submits a job, and any later process can cancel that job.